### Will switching to the beta client break my stream-reading code?

*We have plenty of Ruby code around `client.messages.stream` for the Claude API, and one request now needs a beta feature. I'm bracing for a rewrite of everything that reads the stream.*

The reading code can stay. In the Anthropic Ruby SDK, `client.beta.messages.stream` offers the same helpers as `client.messages.stream`, including `text` and `accumulated_message`. What changes is the call that opens the stream: go through `client.beta` and pass a `betas: [...]` array.

```ruby
stream = client.beta.messages.stream(
  model: :"claude-opus-5-6",
  max_tokens: 64000,
  betas: betas,  # your array of betas
  messages: [{ role: "user", content: "Write a haiku" }]
)

stream.text.each { |text| print(text) }
message = stream.accumulated_message
```

The ordering rule carries over too: use `stream.text` before `stream.accumulated_message`.